WG Leads in the MCP Progressive Disclosure Working Group may triage and close SEPs on their own authority. SEPs are the proposals that move through the Model Context Protocol's SEP process, the route by which the group's recommendations reach the protocol. Two conditions limit this power: the SEP has to lie within the working group's scope, and the Leads have to document the rationale for what they decide.